A tabletop role-playing app keeps months of campaign history in Claude's prompt cache. When Claude Opus 5.5 declines a scene, the developer's own loop resends the conversation to Claude Opus 4.8 and pays to cache everything again.

Fallback credit was built for this case. It is a beta feature of the Messages API, available on select models, and you only need it when you write the retry yourself. Server-side fallback and client-side fallback apply the credit automatically.

Send the `fallback-credit-2026-07-01` beta on the first request and on the retry. Then pass along the token found in the refusal's `stop_details`, within 5 minutes. With the Python SDK, the retry looks like this:

```python
retry = client.beta.messages.create(
    model="claude-opus-4-8",
    max_tokens=1024,
    cache_control={"type": "ephemeral"},
    messages=messages,
    fallback_credit_token=response.stop_details.fallback_credit_token,
    betas=["fallback-credit-2026-07-01"],
)
```

Here `response` is the refused reply. Some refusals carry no token.